**I'm estimating the engineering work to turn the Claude API orchestration mode example into an internal service. Which pieces should be on the list?**

Plan for three additions, because this example of default fan-out to parallel subagents is deliberately small:

1. **Sandboxed orchestration scripts:** the model emits a short program with branching, loops and reduce steps, run in an isolated interpreter, in place of only a flat subtask list.
2. **Durable journaling:** a store that survives process restarts and tolerates concurrent writers across machines replaces the local JSON file.
3. **Budget enforcement:** count subagents across the whole session and refuse to exceed a hard cap.

Also account for the bash tool, which runs model-written commands on the host with no sandbox. It needs sandboxing before any use beyond local experimentation.